"Hosted on Anthropic" is the hosting option for Claude in Microsoft Foundry in which the Anthropic-operated service runs on Anthropic infrastructure. Every Claude model available on Microsoft Foundry can be deployed this way. Global Standard is the only deployment type it supports, so US Data Zone Standard is not possible with it. The option is recommended when a workload needs a model hosted only on Anthropic, or a feature available only when hosted on Anthropic.